Months ago, a team lead set `CLAUDE_CODE_SUBAGENT_MODEL=haiku` so that every helper agent in Claude Code ran on the same model. Since upgrading, she has noticed that her code-review subagent runs on something else, and she suspects the variable broke.

It is working as designed. Two sources take precedence over `CLAUDE_CODE_SUBAGENT_MODEL`: a model Claude passes when it spawns the agent, and a `model` field in the agent's definition. A definition whose `model` field says `inherit` also wins over the variable. Her reviewer's definition has such a field, which explains the change.

Before v2.1.251, the variable overrode both the per-invocation model and the definition's `model` field, which is the behavior she remembers. She can remove the field from the definition, or set `CLAUDE_CODE_SUBAGENT_MODEL_FORCE` to `1` (v2.1.257 or later) to change the precedence.